The RIA Sign plugin for Claude can send a PDF for electronic signature to a single signer or to several. The sender can set a signing order among the signers. Identity checks are available as an option, and they consist of a selfie and an ID photo. RIA Sign delivers these requests to signers over WhatsApp.